Stopping in the `/claude-api hillclimb` loop, which repeatedly changes a Claude-powered app and reruns a fixed eval, has two natural triggers. The first is that the score stops moving. The second is that the budget runs out. Neither removes the user's authority over the loop: the number of rounds to run and the moment to stop remain the user's call, and the workflow asks about them instead of assuming an answer.